**Q: For `homepage` in my Claude Code plugin's manifest, I assume I just link to the source code or my personal site?**

Neither belongs there. The manifest reference in Anthropic's plugin-dev plugin defines `homepage` in `plugin.json` as a URL string linking to the plugin's documentation or landing page. It should point to the plugin's documentation site, the project homepage, a detailed usage guide or installation instructions:

```json
{
  "homepage": "https://docs.example.com/plugins/my-plugin"
}
```

Three kinds of link go elsewhere. Source code belongs in the `repository` field, a personal website belongs in `author.url`, and an issue tracker link should be included in the documentation.